**Q: I'm new to this. In the Claude platform's Skills API, is it true that creating a skill and listing skills use the same URL?**

Yes, that's right. Both operations use the path `/v1/skills`, and the HTTP method determines which one runs:

```
POST /v1/skills    Create Skill
GET  /v1/skills    List Skills
```

A **POST** to that path is Create Skill, and a **GET** to it is List Skills. Neither path contains a skill ID. The `{skill_id}` segment appears only in the endpoints that address one particular skill or its versions, such as Get Skill at `/v1/skills/{skill_id}`.